**The In-chat UI list in the Connectors directory**

**In-chat UI** is the list in Claude's Connectors directory that shows only interactive connectors, meaning connectors that display their service's app inside a Claude conversation. In claude.ai and the Claude desktop app, a user opens it at https://claude.ai/directory/in-chat-ui. Claude for iOS and Android reaches the same **In-chat UI** choice by a different route, through the directory's sort and filter menu.